**Q: Don't I have to pay or install something before Claude can look at a slow function of mine?**

No. Anthropic's article "Optimize code performance quickly," dated October 6, 2025, presents Claude.ai as a free web interface that works in any browser with no setup required. You paste in the slow code and get back complexity analysis and optimization recommendations. According to the article, developers typically paste anywhere from a few lines to entire functions that are causing bottlenecks in their applications. It says Claude then analyzes the code structure, identifies inefficient patterns such as nested loops or redundant operations, and suggests specific optimizations.